**Four imports for OpenTelemetry configuration in the Anthropic Java SDK**

`RequestOptions`, `OpenTelemetryContentMode`, `OpenTelemetryOptions` and `OpenTelemetryRequestOptions` are the Anthropic Java SDK classes imported to configure OpenTelemetry tracing. `OpenTelemetryOptions` configures a client, `OpenTelemetryContentMode` supplies values such as `CONTENT`, and `OpenTelemetryRequestOptions` goes inside `RequestOptions` to set a conversation ID on one call.

```java
import com.anthropic.core.RequestOptions;
import com.anthropic.core.opentelemetry.OpenTelemetryContentMode;
import com.anthropic.core.opentelemetry.OpenTelemetryOptions;
import com.anthropic.core.opentelemetry.OpenTelemetryRequestOptions;
```